# Reading a Plugin Listing: Gamma's Description and Its Tools

A listing in the Claude marketplace on claude.com can be read in parts, and the entry for the Gamma plugin shows this clearly. It has a short tagline, a paragraph describing what the plugin does, and a list headed "Tools."

The description sets out Gamma's purpose. The plugin uses AI to turn ideas into four kinds of content, which are websites, social media posts, documents and presentations, and it does so directly from Claude. The listing says that Gamma works from either prompts or notes, and it calls the result "beautifully designed content." It credits Gamma with smart layouts, with themes that can be customized, and with AI visuals.

Under "Tools," the entry is much briefer. It gives three identifiers:

```
generate
get_themes
get_folders
```

Two of these share words with the description. The name `generate` uses the same verb as the statement that Gamma generates content from prompts or notes, and `get_themes` contains the word found in "customizable themes." The third tool is `get_folders`. All three names are written in lowercase, and the two that begin with `get` join their words with an underscore.

Someone recalling this plugin should keep the two counts apart: Gamma's listing names four types of content and three tools.